**Plugin marketplaces in Claude Desktop v20.12914.0**

A plugin in Claude Desktop comes from a marketplace and can include hooks and programs. Version 20.12914.0, released on 2026-12-31, changed three things about plugins in third-party (3P) deployments: where they run, how they update, and what they need in order to install.

The first change concerned reach. Plugins from marketplaces that users add in the Claude tab became available in Code sessions on the same computer, and this covered marketplaces added before the update. Their hooks and programs ran in those Code sessions too. Some plugins stayed in the Claude tab alone. An administrator who wanted all of them kept out could limit marketplaces in Claude Code's managed settings.

Updates were the second change. User-added marketplaces in the Claude tab gained "Sync automatically", which was on by default for new ones. Plugins that the user hadn't changed then updated about daily, and an update brought along any new hooks and programs. Two settings kept the option off. One was `disableNonessentialTelemetry`. The other was `disableAutoUpdates`, which also stopped app updates.

The third change applied to a different group, the plugins from an organization's own Git marketplaces. These began to install on computers without Git, unless the marketplace's `credentialKind` was `userGit`. On such computers, files kept in Git LFS arrived only as placeholders. A later release made LFS files arrive as placeholders on every computer, and a plugin that needs such a file should have it committed without Git LFS.